**When an MCP server can't find a record created seconds ago**

An online store runs three copies of its MCP (Model Context Protocol) server and keeps each shopping cart in memory. Seconds after Claude creates a cart, `add_item` sometimes reports that no cart matches the `cart_id` handle. The cause is that the second tool call can land on a copy of the server that never stored the cart. A restart would also wipe every cart held in memory. The developers should move the records out of memory and into one database shared by all copies of the server.